Production traffic needs a predictable answer to what happens when the history before a Claude thinking block has been edited. Relying on the default does not give one, because it depends on the model and on the surface serving the request. One request may go through with the check merely recorded as `thinking_mismatch_allowed`, while a subsequent one is rejected with a 400. A harness removes that uncertainty by sending its own value and by tracking the reported entries or the 400 responses. The preserved-thinking field to set is `prefix_mismatch_behavior`.